**Reading two numbers as a spot on the screen**

Hiroshi, a robotics student writing his first desktop controller, finds that the pointer keeps landing in the wrong place. He suspects that he swapped the two numbers or measured from the wrong corner.

In the Claude Messages API's `computer` toolset, the `mouse_move` tool takes a `ComputerMouseMoveInput`, and its `coordinate` field is an array of numbers. The array has `minItems: 2` and `maxItems: 2`, so it holds exactly two values. They are given as (x, y), where x is pixels from the left edge and y is pixels from the top edge.

```json
{"coordinate": [800, 50]}
```

This input means 800 pixels from the left and 50 pixels from the top. Because y is counted from the top edge, a larger y is lower on the screen. Hiroshi should read the first number as horizontal, read the second as vertical, and treat an array of any other length as invalid.